Code Presentation is the part of the cookbook-audit skill (in anthropics/claude-cookbooks) that governs how code appears in Anthropic Cookbooks. Every code block should be preceded by explanatory text, and what was learned should be explained after the code executes. Comments explain why, not what, supported by meaningful variable names. The model name is defined as a `MODEL` constant at the top, and `dotenv.load_dotenv()` is used instead of `os.environ`:

```python
import dotenv

dotenv.load_dotenv()

MODEL = "claude-opus-5-5"
```